The lead developer of a language-tutoring app built on the Claude API is writing an internal runbook. One heading is still blank: the reasons an Anthropic employee might open a prompt or a response from the app. She has drafted guesses such as product research and curiosity, and she wants to replace them with the real conditions.

Access Transparency, the Claude Platform capability that records human access to an organization's data by Anthropic personnel, defines those conditions. Access occurs only for safety review or incident response. Human access also occurs only under a published reason code. Her runbook can therefore list two purposes, safety review and incident response, and drop the guesses. When Access Transparency is enabled for her organization, each such view of retained covered content is written as an `anthropic_access` activity to the Compliance API Activity Feed.